Update workspace settings and List workspace reservation questionnaires are the only two Zoom Workspaces endpoints with a `:master` OAuth scope in the Zoom plugin's granular-scopes reference (Anthropic's knowledge-work-plugins repository). The first is listed with `workspace:update:setting:admin` or `workspace:update:setting:master`. The second is listed with `workspace:read:reservation:admin` or `workspace:read:reservation:master`. All other Workspaces endpoints show plain or `:admin` scopes, or `:admin` alone.